**Q: I'm new to this repo. What can an individual user customize in Canopy, and can they back up their stuff?**

Canopy's build plan, kept in Anthropic's archived `anthropics/riv2025-long-horizon-coding-agent-demo` repository, describes user profile settings for the JIRA-like app. Preferences include theme (Light, Dark or System), a default project that is auto-selected on login, whether the sidebar is collapsed by default, whether issue detail opens as a panel or a modal, and date format. Notifications are marked as a future feature.

Backups fall under data management, which offers three actions: export all data as a JSON backup, import data to restore from a backup, and clear all data, which resets the app.